**Worked example: from a new product to a page plan with Automations.app's Keyword Research Skills**

Suppose a retailer is adding standing desks to its range and has to decide which pages to write. Three skills in Keyword Research Skills, the Claude marketplace plugin made by Automations.app, fit this job, going by the descriptions in the plugin's listing. The order below is one possible sequence.

1. **Collect ideas.** Research for a new market or product is the stated starting case for `keyword-discovery`. The retailer has a seed topic ("standing desks"), the phrases its customers use and an export of its own queries. The skill draws keyword ideas from seed topics, customer language, first-party query exports and authorized keyword data.

2. **Sort variants into pages.** The resulting list may hold close variants such as "standing desk" and "stand-up desk". The `keyword-clustering` skill groups variants by two signals: overlapping organic URLs, meaning the same unpaid search results appearing for different queries, and user intent. Its purpose is to settle which queries belong on one page and which need distinct pages.

3. **Check intent before writing.** Before the retailer picks a landing page or briefs content, `keyword-intent` applies. It classifies the intent behind a keyword using evidence from SERPs (search engine results pages), mixed-intent flags and page-format recommendations.

At the end, the retailer has candidate keywords, a grouping of them into shared or separate pages, and an intent classification to consult when writing briefs.